**Q: I can see how many people touched a skill, but my manager wants to know how many times it actually ran. Which number is that?**

Use `invocation_count` from the Claude API's Get Skill Usage endpoint (`GET /v1/organizations/analytics/skills`), which requires a Claude Enterprise plan and a key with the `read:analytics` scope. It is the total number of times the skill was invoked, the true number of uses, whereas `distinct_user_count` tells you the number of users. One member invoking a skill ten times adds ten to the first and one to the second. It is the skill analog of the plugin `invocation_count`.

For a period, send `starting_date` and `ending_date`: this date-range rollup mode returns the window's sum directly. The field is null when invocation reporting is not enabled for your organization.